Noor maintains a server that supplies onboarding checklists to AI clients. It returns one generic failure for everything, so client developers cannot tell a mistyped address from a crashed database.

Her checklists are skills (a `SKILL.md` file plus supporting files) served through the MCP Skills extension (`io.modelcontextprotocol/skills`), which assigns two JSON-RPC error codes:

- `-32602` (Invalid params) for an unknown skill, an unknown file, or an invalid directory URI.
- `-32603` (Internal error) for an internal server failure.

A `skills/get` request for a URI that the server does not serve should therefore return `-32602`, which stops loading on the host, the application requesting the skill. A skill that is merely absent from `skills/list` is not unknown and must still be returned. The database crash gets `-32603`. Verification mismatches use neither code, because hosts handle them locally.